**Q: I invited Claude to our Slack channel and Slack confirmed it. But when I mention it, I get a notice beginning "Claude isn't on in this channel yet." Did I do the invite wrong?**

Your invite was fine. That notice means your admin hasn't finished setting up Claude Tag, the feature that lets Claude answer `@Claude` mentions in Slack, and the fix requires that admin. Here the admin is whoever manages your organization's Claude account at claude.ai, who is often not your Slack administrator. Pass along the wording of the notice and ask them to finish launching Claude Tag. If you're unsure who that is, ask whoever set Claude up in your workspace.